The Connectors tab of Claude's unified directory displays the catalog of services that a user can connect Claude to. It is the same catalog of services, presented in the unified view alongside the Skills and Plugins tabs. Clicking "Connect" on any service in the catalog starts the authentication flow for that service.